**Briefing: the IPGeolocation.io MCP Server**

The IPGeolocation.io MCP Server is the official MCP server from ipgeolocation.io. An MCP (Model Context Protocol) server supplies named tools that Claude can call. This one is listed as a plugin in the Claude marketplace on claude.com, and its listing carries an "Add to Claude" link.

*Scope.* The server provides 16 tools, spread over seven areas:

1. IP geolocation
2. IP security
3. Abuse contact lookup
4. ASN (autonomous system number) data
5. Timezone lookups and conversions
6. Astronomy data
7. User-agent parsing

Despite the word "geolocation" in its name, the server therefore reaches well beyond locating IP addresses. Timezones, astronomy and user agents are part of the same set of 16 tools.

*Plans.* According to its marketplace listing, the server supports free API plans as well as paid ones.

*Bulk work.* Three of the 16 tools have "bulk" in their names: `bulk_lookup_ip`, `bulk_security_check` and `bulk_parse_user_agent`. In this MCP server, bulk operations use a default cap of 1,000 items per request. The figure has three qualifiers: it is a default, it is counted per request, and it is stated for this MCP server.

The listing's one-line summary reads: "Official MCP server for IP geolocation, IP security, abuse contacts, ASN, timezone, astronomy, and user-agent parsing."